An IT support specialist got a ticket from a sales rep: Claude could not find a pricing spreadsheet that the rep knew existed. The rep was asking in "Ask Your Org", the enterprise search project on Claude Team and Enterprise plans.

The specialist can work through the three conditions that define what Claude can access in that project. First, the data must come from a connector, meaning a link to a service such as Google Drive, that this user has individually added and authenticated to. A colleague's connection does not count. Second, the user must have permission to view the data in the original system. Third, the data must be potentially relevant to the user's search queries. So the checks are whether the rep connected the service, whether she can open the spreadsheet there herself, and whether her question actually pointed toward it.